A member of a Claude Team or Enterprise organization who opens https://claude.ai/admin-settings/claude-code and reads that they lack access cannot make the edit personally. The change has to be requested from someone with the Owner or Primary Owner role. That address leads to Organization settings > Claude Code > Managed settings in the claude.ai console, which is where an organization configures server-managed settings, the central configuration that Claude Code fetches from Anthropic's servers.